**`memories.create()` for restoring a deleted memory**

In the Python SDK, `client.beta.memory_stores.memories.create()` adds a memory to a Claude Managed Agents memory store (beta), and it is also the method that revives a memory after deletion. Retrieve one of the deleted memory's versions (immutable `memver_...` snapshots), then pass its `content` to create instead of update. The wanted version must still be retained for this to work. Here `version_id` names that snapshot and `store` is the memory store:

```python
version = client.beta.memory_stores.memory_versions.retrieve(
    version_id,
    memory_store_id=store.id,
)
client.beta.memory_stores.memories.create(
    store.id,
    path="/preferences/formatting.md",
    content=version.content,
)
```